IP allowlists, encryption keys and data retention settings configured in a customer's Claude Platform organization do not apply to requests that a linked third-party platform sends. The reason is where the requests run: in the platform's organization, even when the customer's organization is the one being billed. This caveat holds for linked billing, a beta feature of the Claude Platform.